**Delegation to specialists in the guided demo**

Handing work to specialists is the capability that the demo agent gains in its third run in the Agent SDK Workshop (`anthropics/agent-sdk-workshop`). The Python Claude Agent SDK primitives behind that delegation are `AgentDefinition` and the `Task` tool. Because the guided demo numbers its four stages from 0, this run is stage 2, and the participant reaches it by flipping `ENABLE_SUBAGENTS` in `config.py`.